**We run Claude through Microsoft Foundry, not directly against Anthropic. Did automatic caching skip us?**

It included you. Automatic caching for the Messages API was released on February 19, 2026 on two platforms: the Claude API and Microsoft Foundry. The feature took one `cache_control` field in the request body, cached the last cacheable block, and advanced the cache point as a conversation got longer. It was an addition rather than a replacement. Block-level cache control, where you manage the breakpoints yourself, kept working, and the two could be combined in cases that called for fine-grained optimization. A team with hand-placed breakpoints therefore had no need to throw them out in order to adopt automatic caching.